A wedding photographer gets texts on her Mac from clients, venues, second shooters and family. She wants her Claude Code assistant to work with a few of those conversations, and she asks which texts it would actually see.

The iMessage channel plugin for Claude Code, in the `anthropics/claude-plugins-official` repository, reads the Mac's Messages database directly:

```
~/Library/Messages/chat.db
```

Since the plugin works from that database, every text sent to the Mac arrives at its access gate, whichever contact sent it and whichever chat it came in. The gate is the plugin's access control, and it selects which conversations the assistant should see. Under the default `allowlist` policy, only her texts to herself pass at first. Another sender gets through once she adds their address with `/imessage:access allow <address>`.